The mcp-tunnels plugin by Anthropic targets one path: manual credentials, a single host and local testing. Its README sends other cases to the official deployment guides, "Deploy with Docker Compose" and "Deploy with Helm". Those cases are a hardened single-host deployment (non-root, read-only rootfs, dropped capabilities), a Kubernetes deployment, and programmatic access via Workload Identity Federation.